**Q: I'm new to Azure. Where do I put our tenant ID in the admin consent link for the Claude Office add-in's Entra SSO?**

You don't put it anywhere. Every customer uses the same URL, with no substitution:

```
https://login.microsoftonline.com/organizations/adminconsent?client_id=c2995f31-11e7-4882-b7a7-ef9def0a0266&redirect_uri=https://pivot.claude.ai/auth/callback
```

The `/organizations/` part of the path works out the tenant from whoever signs in, so the link applies to the tenant of the Global Admin who opens it. This is the URL that the claude-for-msft-365-install plugin's `/claude-for-msft-365-install:consent` command supplies, and it is needed only when the add-in manifest sets `entra_sso=1`. Copy it exactly as written.